**Why find-and-replace is wrong for some short names**

A small theater's box-office agent runs on Docker Compose and refers to outside machines by names with no dot, such as `proxy` and `mailhost`. Preparing to upgrade self-hosted Claude Managed Agents from 0.17.0, the developer plans to expand them all to full domain names.

Where the name appears decides the fix for upgrades from 0.17.0 or earlier:

- **In an `issuer_url`, a vault credential, or a URL that an existing session uses:** the name stops resolving, but tokens and credentials depend on it, so keep it. In `docker-compose.yml`, map it to its address under `extra_hosts` for `cma-server`, and repeat that for any `cma-egress` service.
- **Anywhere else, for an outside host:** switch to the fully qualified name.

If only `proxy` appears in a credential, it gets mapped and `mailhost` gets expanded.